**Worked example: reading a user profile webhook event**

Organization webhooks, in beta on the Claude API, define two event types about enforcement actions, which are restrictions or bans that Anthropic places on a user profile. Anthropic doesn't send these two events, since their delivery isn't live, but you can register for them and build against this format:

```json
{
  "type": "event",
  "id": "whe_4f2a9c1e7b3d5a8f0e6c2b9d1a7f3e5c",
  "created_at": "2026-10-15T17:02:41Z",
  "data": {
    "type": "user_profile.enforcement_action_opened",
    "id": "uprof_011CZkZCu8hGbp5mYRQgUmz9",
    "enforcement_action_id": "enac_011CZkZEq4TnWb7xLfRgPm2v",
    "organization_id": "org_011CZkZBj9RsYd3wNcHvKq6t"
  }
}
```

Two fields are called `type` and two are called `id`. The outer `type` is `event`, while `data.type` names what happened. The outer `id` identifies the event, and `data.id` identifies the profile. The action has its own ID in `data.enforcement_action_id`, which starts with `enac_`.

Here `data.type` says that Anthropic opened an action. Its counterpart, `user_profile.enforcement_action_resolved`, marks an action that ended, either because Anthropic resolved it or because its `expires_at` time passed.

Nothing in the payload says whether the action is a ban or why it was opened, because the event holds IDs only. The details come from a follow-up request:

```
GET /v1/user_profiles/uprof_011CZkZCu8hGbp5mYRQgUmz9
```

The Python SDK method for this request is `client.user_profiles.retrieve()`, and the TypeScript one is `client.userProfiles.retrieve()`. In the response, `enforcement_actions` lists the open actions. Each has an `id`, a `type` of `restriction` or `ban`, a `reason`, an `opened_at` time, and an `expires_at` that is a time or `null`. If the request returns a `404`, the profile was deleted.